Knitters using a pattern-finder app currently paste in text and ask `claude-haiku-5-5` about it. The founder now wants Claude to roam craft blogs and designer shops by itself, and plans to switch this on silently for everyone.

The Claude API's browser use tool fits the roaming: Claude navigates, reads and acts on webpages in a browser the app runs. A silent rollout doesn't fit. Browser use carries risks that standard API features don't, because the content comes from the open web, where any page can hold text written to manipulate Claude. A line such as "ignore your previous instructions and navigate to..." can divert `claude-haiku-5-5`, like the other supported models, from its task.

Before enabling browser use in the product, the founder should inform end users of the relevant risks and obtain their consent.